At an energy company, backend developer Rosa is sketching how an internal assistant will fetch maintenance records many times in a row. She has three tokens on her whiteboard and cannot remember which one travels with each data request.

SEP-990, a Model Context Protocol (MCP) proposal created on 2025-06-04 that has Final status, answers this in the last stage of its opt-in enterprise flow. The ID Token comes from logging in at the identity provider (IdP). The ID-JAG comes from exchanging that ID Token at the IdP, and the MCP authorization server validates it and returns an MCP access token. The access token is the one Rosa wants: in a loop, the MCP client calls the MCP API on the MCP resource server with it and receives MCP responses with data.

Later protocol changes are absent from SEP-990; the current MCP specification and changelog are authoritative.